The same tool may be labeled one way in one Claude product and differently in another, or change labels later, when its calls reach an Inference hooks AI security server at a Claude Enterprise organization. Its arguments' fields can shift as well, even between conversations, since the protocol doesn't fix them. Two measures address this: pick a verdict for calls no rule covers, and compare rules with real traffic by keeping and regularly reviewing a log of each call's `tool_name` and `tool_info`.